Between jobs, a roofer named Anneke has four things on her mind. Homeowners need a way to ask her for an estimate, new messages need answers, her rates have just changed, and she wants a web address that belongs to her business.

The Claude marketplace listing for the Business Websites by Sitelas plugin, which lets a local business build and run its website from Claude, names a feature for each concern. It offers quote forms for the estimate requests. Replies to new enquiries are drafted in Claude. Price and service updates are made by chat, which is how Anneke would change her rates. The listing also offers "your own domain," meaning the business's own web address. Roofers are one of the trades that the listing says the plugin is for.